**Credential creation succeeded. Does that mean my token is valid?**

A successful create tells you only that the credential was stored. Vaults in Claude Managed Agents (beta), which hold the third-party credentials for an end user, save values as you provide them and do no validation until session runtime. A mistyped or revoked token is therefore accepted when you add it.

The problem appears later, during a session, as an authentication error or a downstream error. That error is emitted, but it does not block the session, which carries on. Watch for these errors while the session runs, since neither the create response nor the fact that the session keeps going confirms that the credential works.